The operations lead at a logistics company has dispatchers working in browsers, analysts at desktop machines and field supervisors who mostly use phones. Before proposing a new Claude feature to leadership, she needs to know whether all three groups could use it and whether anything could rule an organization out.

The feature is unified Claude, Anthropic's beta that puts chat and Cowork in one place. It is available on web, desktop and mobile for Team and Enterprise organizations, so all three kinds of device are covered.

There are exclusions to check first. As of the October 8, 2026 announcement, the beta wasn't yet available to organizations that use any of these:

- HIPAA
- customer-managed encryption keys (CMEK)
- zero data retention (ZDR)

If her company is on a Team or Enterprise plan and uses none of the three, it can opt in.